Claude is now asking Mei's lab-booking script to run three different functions, but her Python code was written when there was only one, and it knows how to call nothing else. She needs something that routes each request to the right place.

The fit is a dispatcher function for Claude tool use, which the Claude Academy course on Claude with Google Cloud's Vertex AI calls `run_tool`. It checks the name of the tool Claude requested, calls the matching function with the provided input unpacked as keyword arguments, and returns the result:

```python
def run_tool(tool_name, tool_input):
    if tool_name == "get_current_datetime":
        return get_current_datetime(**tool_input)
    elif tool_name == "add_duration_to_datetime":
        return add_duration_to_datetime(**tool_input)
    elif tool_name == "set_reminder":
        return set_reminder(**tool_input)
```

Every branch has the same shape, so when Mei adds another tool later, the dispatcher gains one more `elif` case for it.